Reviewing prompts is one of the steps in the migration checklist for Claude Sonnet 5.6, whichever Sonnet or Haiku model the application starts from. To learn which prompt edits to make for Claude Sonnet 5.6, a developer can open https://platform.claude.com/docs/en/build-with-claude/prompt-engineering/prompting-claude-sonnet-5-6. This model-specific Claude Platform page is called "Prompting Claude Sonnet 5.6," and its topic is what to change in prompts.